**I copied a tool definition template, with `name` and `strict: true`, and changed the type to the browser toolset. Why is it rejected?**

The browser use tool is a client toolset: a single Anthropic-defined entry that supplies many member tools, which your application executes. Several options aren't supported on client toolsets, and the Claude API returns `invalid_request_error` if the `browser_toolset_20260801` entry includes any of them:

- a `name`
- `strict: true`
- `input_examples`
- `defer_loading` set on the entry itself
- a code execution caller listed in `allowed_callers`

Remove those from your template. The entry in the `tools` array needs its type and no name:

```json
{ "type": "browser_toolset_20260801" }
```

`defer_loading` is accepted inside a member's value in the entry's `configs`, just not at the top level of the entry.